The **Keys** section of the API settings page in claude.ai, reached through **API** under **Organization settings**, is where an Enterprise Admin API key is deleted. If the key isn't listed there, delete it on the API keys page of admin.claude.com (`https://admin.claude.com/api-keys`). Deletion is required to stop the key: signing out its creator with the beta Claude Enterprise request `POST /v1/organizations/users/{user_id}/sign_out` leaves it working.